**Reporting that the user skipped "Which database should I use?"**

Suppose an agent on the TypeScript Agent SDK asks "Which database should I use?" through `AskUserQuestion` and the user skips it. The application allows the call and uses the question text as the key twice: in `answers`, to describe the skip, and in `annotations`, to mark it `unanswered: "skipped"`. The annotation belongs there only if `ask_user_question_unanswered_v1` is among `SDKSystemMessage.capabilities`.

```typescript
const q = "Which database should I use?";
return {
  behavior: "allow",
  updatedInput: {
    questions: input.questions,
    answers: { [q]: "The user skipped this question" },
    annotations: { [q]: { unanswered: "skipped" } }
  }
};
```

This object is returned from the `canUseTool` callback.